**Worked example: matching a day's requests to Bitrise MCP tools**

A release manager has added the Bitrise MCP plugin from the Claude marketplace. According to the plugin's listing, the Bitrise MCP Server gives AI assistants secure, full access to the Bitrise mobile CI/CD (continuous integration and continuous delivery) platform, so the whole mobile delivery pipeline can be managed in conversation. This example pairs the manager's plain-language requests with the listed tools, the named operations available to the assistant, whose names fit each request.

*Morning: apps and people.* The manager asks for a new connected app, which corresponds to `create_connected_app`. A request to form a workspace group matches `create_workspace_group`, and putting a colleague into a group matches `add_member_to_group`. Testers have separate tools: `create_tester_group` forms the group, and `add_testers_to_tester_group` fills it.

*Afternoon: CodePush updates.* The manager needs an upload URL for an update, and `codepush_generate_update_upload_url` is the tool named for that. "Which updates exist?" points to `codepush_list_updates`. A question about one particular update points to `codepush_get_update`, and a question about its status points to `codepush_get_update_status`. Modifying the update fits `codepush_patch_update`. When the manager asks for metrics, the matching name is `codepush_get_metrics`.

*End of day: cleanup.* Two removals remain. An unwanted CodePush update corresponds to `codepush_delete_update`, while an app that is no longer needed corresponds to `delete_app`.